**Isn't the idle timeout capped at 24 hours?**

*I once saved 72 hours for the session idle timeout in our Claude for Government tenant, and it was ignored. I assumed 24 hours was the ceiling and left the value there.*

Twenty-four hours is the default, but it is not the maximum. Claude for Government release 2026.08.26.1 changed the "Session idle timeout" setting so that a tenant admin can set it as high as 96 hours (5,760 minutes), while the default stayed at 24 hours. Review your leftover value: a tenant value above 24 hours that was saved earlier, and ignored until that release, began to apply, up to 96 hours. Your 72 hours falls within that range.